**Q: I asked our accounts payable veterans to write down everything they know so we can build evals, and they're stuck. How else can I get their knowledge?**

Show them specific cases instead. Anthropic's article "Don't let infrastructure slow down your agent build" names expert judgment as the main dependency for agent evals, and says experts can rarely put years of career judgment into words on request. What they can do is look at a specific case, read what the agent concluded and say what is wrong.

In the article's hypothetical accounts payable example, the team reviews an invoice exception and says, "that's wrong, a small overage from this supplier is always the freight surcharge."